**Q: The MCP tunnel images are signed by Anthropic, so Docker will reject a bad one on pull, won't it?**

It won't. Docker doesn't check these signatures, and neither do Helm or Argo CD. Anthropic's release workflow signs three artifacts for Claude Enterprise MCP tunnels: the Helm chart, the `tunnel-gateway` image (which is the proxy), and the `tunnel-client` image. Since the deployment tools ignore those signatures, verification falls to you, using cosign 3 or later.

This isn't a one-time task for the first deployment. Check the signatures ahead of every install and every upgrade of the tunnel stack.